**Where retrieved context goes in the request to Claude**

Retrieved context travels in the user message, right after the question, in the Claude Cookbook's Python RAG tutorial for MongoDB (March 2024). The content string opens with "Answer this user query: ", adds the query, continues with " with the following context: ", and ends with the compiled search results held in `search_result`:

```python
messages=[{"role": "user", "content": "Answer this user query: " + query + " with the following context: " + search_result}]
```

This list is passed, along with `model="claude-opus-5-5"`, `max_tokens=1024` and a `system` prompt, to `client.messages.create`.